# How to call Add Federation Rule Workspace with curl

These steps turn on a workload identity federation rule for one workspace using the Claude API's beta Add Federation Rule Workspace endpoint.

**1. Get the right credential.** The endpoint takes an OAuth access token that carries the `org:admin` scope. Obtain one by running `ant auth login --scope org:admin`, or get one through a workload identity federation rule. An Admin API key will not work, because this endpoint does not accept them.

**2. Collect two IDs.** The rule's ID is a string that goes in the URL as the path parameter `federation_rule_id`. The workspace's tagged ID, which looks like `wrkspc_01AbCdEfGhJkLmNpQrStUvWx`, is a string that goes in the JSON body as `workspace_id`.

**3. Choose headers.** Besides `Authorization` and `Content-Type`, two headers are optional: `anthropic-version`, a string, and `anthropic-beta`, an array of AnthropicBeta values. The request below sends the first and leaves out the second.

**4. Send the request.**

```bash
curl https://api.anthropic.com/v1/organizations/federation_rules/$FEDERATION_RULE_ID/workspaces \
    -H 'Content-Type: application/json' \
    -H 'anthropic-version: 2026-10-21' \
    -H "Authorization: Bearer $ANTHROPIC_API_KEY" \
    -d '{
          "workspace_id": "wrkspc_01AbCdEfGhJkLmNpQrStUvWx"
        }'
```

The variable name `ANTHROPIC_API_KEY` can mislead. Whatever the variable is called, the Bearer value must be the `org:admin` OAuth access token from step 1. Set `FEDERATION_RULE_ID` to the rule's ID before running the command, and replace the sample workspace ID with your own.